**One beta string across clouds, where the beta is accepted**

An application that reaches Claude through several clouds doesn't keep a different name per cloud for an experimental feature: the beta name is identical on each platform that accepts it. Acceptance is what varies, since a platform may not take every beta. The delivery method is shared by Claude in Microsoft Foundry, Claude Platform on AWS, both versions of Claude Models on Google Cloud (Anthropic managed and Google managed), the `bedrock-mantle` endpoints of Claude in Amazon Bedrock, and the Claude API. Each of them looks for the name in the `anthropic-beta` header:

```http
anthropic-beta: BETA_FEATURE_NAME
```